**Q: What does the JSON look like when Zoom tells my server a meeting started?**

The partner-built Zoom plugin's meeting-lifecycle example shows this sample `meeting.started` webhook body:

```json
{
  "event": "meeting.started",
  "event_ts": 1707486720000,
  "payload": {
    "account_id": "abc123",
    "object": {
      "id": "93123456789",
      "uuid": "xyzAbC1234==",
      "host_id": "def456",
      "topic": "Q1 Planning Meeting",
      "type": 2,
      "start_time": "2025-03-15T14:00:00Z",
      "duration": 60,
      "timezone": "America/New_York"
    }
  }
}
```

There are three top-level fields: `event`, `event_ts` and `payload`. Inside `payload` are `account_id` and an `object` describing the meeting through `id`, `uuid`, `host_id`, `topic`, `type`, `start_time`, `duration` and `timezone`. A handler therefore reads the meeting's title as `payload.object.topic`. In this sample, the `id` is a quoted string.